**Telling Claude what changed in the browser**

A new tab, a download event, a navigation stopped by your request hook, or a native dialog your driver dismissed all need to be reported when you write a driver for the browser toolset (beta, Anthropic Python and TypeScript SDKs). Collect those that occurred since the last report in `state_changes`, and return them together with every open tab. The SDK asks for this report after each call that produces a result, even a refused or failed one, by calling `_browser_state` in Python or `browserState` in TypeScript.